An IT administrator at a travel agency keeps an inventory of every add-on that staff use with Claude. For each one she records what parts it contains and which outside address it talks to. The marketing team has just asked for a plugin to handle its search advertising, so she needs those details.

The plugin is Google Ads by Markifact, made by Markifact and listed in the Claude marketplace. It has four components. One is a connector named Markifact, which connects to `api.markifact.com`. The other three are skills:

- `getting-started`, for onboarding and guidance on the plugin's workflow
- `google-ads`, for working with Google Ads through Markifact
- `google-ads-audit`, for running a full Google Ads audit through Markifact

Her inventory entry therefore lists one connector with the address `api.markifact.com` and three skills.